# Code review: a Claude Code `managed-settings.json` with four problems

This proposed file configures `policyHelper`, the Claude Code feature that runs an executable to compute an organization's managed settings.

```json
{
  "policyHelper": {
    "path": "/usr/local/bin/../lib/claude-policy",
    "timeoutMs": 500,
    "refreshIntervalMs": 30000
  },
  "autoConnectIde": true
}
```

**`path`.** The `..` segment isn't allowed. Claude Code needs an absolute, normalized path with no `.` or `..` segments, and a violation fails the helper run. A Windows version of this file would need a drive-letter or UNC path ending in `.exe`.

**`timeoutMs`.** The floor is `1000` milliseconds. Claude Code reports a lower value as a dropped entry and starts on the remaining managed settings with no helper. Removing the field gives the default of `10000`. Avoid too tight a limit, because a timeout counts as a failure just like a non-zero exit, and a failed startup run stops Claude Code from starting.

**`refreshIntervalMs`.** Thirty seconds is too short. Use `60000` or higher, or `0` to disable refresh. Leaving it unset means a single run at startup.

**`autoConnectIde`.** This is a global config key, so Claude Code ignores it everywhere except `~/.claude.json`. It is a Boolean, `false` by default, and `true` connects Claude Code to a running IDE when it starts from an external terminal. Developers who leave it `false` still connect inside a VS Code or JetBrains terminal, or with `--ide`.

Corrected file:

```json
{
  "policyHelper": {
    "path": "/usr/local/lib/claude-policy",
    "timeoutMs": 5000,
    "refreshIntervalMs": 60000
  }
}
```